Every morning a team lead watches a dozen developers take turns reciting what they did yesterday, and he wants some of that time back. A relevant result appears in Anthropic's case study of LaunchNotes. According to it, teams using Graph with Claude in Amazon Bedrock cut stand-up meeting time by 50%. A stand-up is the short recurring status meeting that engineering teams hold. Graph is the LaunchNotes developer productivity product, and it combines data from GitHub, Jira, and Linear with Claude's analysis. The case study attributes the reduction to personalized, automated updates. The 50% figure is the case study's reported result for teams using Graph, and the lead should present it that way.